**Q: I heard file search in Claude Code got faster on Windows, and that it applies to Bedrock users too. Right? And is there an off switch?**

Right on both counts. On Windows, Claude Code 2.1.352 improved the speed of Grep and Glob, its search tools, by reusing one search process. The improvement includes sessions on Bedrock, Vertex and Foundry.

Opting out takes two things together. Set this environment variable:

```
USE_BUILTIN_RIPGREP=0
```

Also have `rg` on your `PATH`. The opt-out is described as that combination, `USE_BUILTIN_RIPGREP=0` with `rg` on `PATH`, so check both if you want to leave the Windows change behind.